`MCP_PROTOCOL_NEGOTIATION` is an environment variable that changes whether Claude Code's v2 client runtime asks MCP (Model Context Protocol) servers about protocol revision 2026-07-28. It takes two values. `legacy` stops Claude Code from asking. `auto` is for an upgraded stdio server that still connects on the earlier handshake. Don't set `auto` if your session uses channels (MCP servers that push messages into a session), because it can stop channel messages. In compatibility mode (`MCP_SDK_GENERATION=v1`), every server uses the earlier handshake whatever value you set.

```
MCP_PROTOCOL_NEGOTIATION=legacy
```